**My event loop exits on `span.outcome_evaluation_end`, yet the agent is sometimes still working afterwards. What should I break on?**

That event fires whenever the grader finishes scoring one iteration of an outcome, the rubric-graded task in a Claude Managed Agents (beta) session. When its `result` is `needs_revision`, the session keeps running and the agent begins another iteration, so breaking on the event alone exits too early.

Your drain loop, the code that reads stream events until the session is finished, should keep the usual idle-break gate, which outcomes don't change:

```js
event.type === 'session.status_idle' && event.stop_reason?.type !== 'requires_action'
```

This JavaScript condition is true when the session has gone idle and isn't waiting on your client. Read `span.outcome_evaluation_end` for each verdict, and let the gate decide when to stop.